**Lecture notes: thinking modes and effort in current Claude models**

Claude models have offered two ways to govern thinking. In *extended thinking*, found on earlier models, the developer sets the amount by hand through `budget_tokens`. In *adaptive thinking*, the model decides how much to think, and the developer steers that decision with the effort parameter.

Four models in the current lineup all use the adaptive approach, with a difference in labeling and in default effort on the Claude API:

| Model | Thinking | Default effort |
| :-- | :-- | :-- |
| Claude Fable 5.2 | Adaptive (always on) | `high` |
| Claude Opus 5.6 | Adaptive (always on) | `medium` |
| Claude Sonnet 5.6 | Adaptive (always on) | `medium` |
| Claude Haiku 5.5 | Adaptive | `medium` |

Three observations follow from the table.

1. Claude Haiku 5.5 is the only one of the four without the "always on" qualifier. Adaptive thinking is on by default for it.
2. A request that leaves effort unset runs at `high` on Claude Fable 5.2 and at `medium` on the other three, so swapping models can change the effort level without any edit to that setting.
3. When Anthropic's model comparison gives no default effort value for a model, that model doesn't support the effort parameter.

A separate rule governs what Claude Haiku 5.5 produces while thinking. Its thinking blocks are usable only within the originating account or an account linked to it. An application that stores responses under one account and reuses them under an unlinked account cannot rely on those blocks.

*Review question.* A developer coming from an earlier model asks which control sets thinking depth on Claude Haiku 5.5. The answer is effort; `budget_tokens` belongs to extended thinking on earlier models.